# Code review: a Python channel inventory for the Claude Tag API

The script under review lists Slack channels through the Claude Tag API (beta, Claude Enterprise organizations only). `fetch_page` and `extract_channels` are the author's own helpers around raw HTTP.

```python
params = {"slack_workspace_id": "T01ABCD2EFG", "limit": 100}
while True:
    body = fetch_page(params)
    channels = extract_channels(body)
    if len(channels) < 100:
        break
    params["page"] = body["next_page"].lower()
```

**The exit test is wrong.** A channel page can be short or even empty and still have more pages behind it. Break when `body["next_page"]` is `None`, the Python form of `"next_page": null`.

**The cursor is modified.** `next_page` must go back as `page` exactly as received. Drop `.lower()`, and never parse or assemble a cursor.

**The loop isn't needed.** The Anthropic Python SDK's auto-paginating iterator requests further pages itself, as does the `ant` CLI, so `limit` doesn't bound the total. Manual paging is required with cURL or the CLI's `--format raw`. Suggested replacement, which passes Slack's own workspace ID:

```python
client = anthropic.Anthropic()

for channel in client.beta.organization.claude_tag.slack_channels.list(
    slack_workspace_id="T01ABCD2EFG"
):
    print(f"{channel.id}: {channel.slack.channel_id}")
```

**For any later parsing of settings.** Don't raise on an unfamiliar `type`. New values can appear at any time for a guest policy, a reply mode, a setting's source, a Bundle target, a credential's authentication and a domain entry's action, so keep them as plain strings. Treat `error.details.error_code` likewise, and act on the HTTP status when the code is unknown.